**Knowing that EFS works, and when real traffic can start**

*Test requests sent for our EFS setup. We hold the bucket. What does success look like, and can I go live right away?*

Look in your bucket for new objects under `slab/` or `safeguards-data/slab/`. Their arrival shows that your Enterprise Frontier Safeguards (EFS) setup on Claude Platform is working. Don't switch over immediately: once the first new object shows up, wait 10 minutes before sending real traffic. If nothing arrives, there are checks to follow for an Amazon S3 bucket and for a Cloud Storage bucket. This test assumes that no other workspace already sends data to the same bucket, since that case uses another check.